`helm uninstall` is the last of three commands that stop a departing Helm install of a Claude Enterprise MCP tunnel. The deployment is first scaled to zero, and the uninstall runs only after a wait of up to 330 seconds for the gateway pods succeeds. Use the install's own cluster context and name.

```bash
kubectl -n mcp-tunnel scale deployment/mcp-tunnel --replicas=0
kubectl -n mcp-tunnel wait --for=delete pod --timeout=330s \
  -l app.kubernetes.io/instance=mcp-tunnel,app.kubernetes.io/component=gateway &&
  helm uninstall mcp-tunnel -n mcp-tunnel
```

On a timeout, check `kubectl -n mcp-tunnel get pods` for a stuck pod before running the commands again.